**Where a person's background goes in a Clinical Trial Forecast run**

Someone asking the Clinical Trial Forecast skill (anthropics/life-sciences repository) for a trial's probability of success may supply background. When they have done so, a helper agent finds it at `intake/notes/background.md`. Prompts may refer to this material by a short name instead of its path, so the helper has to connect the two: that file is what a prompt means when it mentions the "intake".